# Questions and answers: who may talk to a Claude Code channel?

**What is a channel, and who can use one?**
It is an MCP server that pushes chat messages, webhooks or alerts into a running Claude Code session. Channels are in research preview, which includes Telegram, Discord, iMessage and fakechat. Team and Enterprise organizations must enable the feature explicitly.

**Why does a channel need to filter senders at all?**
Without a gate, anybody able to reach the channel's endpoint can place text in front of Claude, which opens the door to prompt injection. A server connected to a chat platform or exposed on a public endpoint must verify the sender first and emit only afterward.

**How do the Telegram and Discord channels decide whose direct messages to accept?**
Each keeps an allowlist of senders and gates direct messages on it. The list is bootstrapped by pairing.

**Where can I study the pairing code?**
Both implementations live in the GitHub repository `anthropics/claude-plugins-official`. The Telegram channel is in `external_plugins/telegram` and the Discord channel is in `external_plugins/discord`. Either one shows the flow in full.

**Does iMessage bootstrap its list by pairing too?**
It doesn't. When the iMessage channel starts, it looks up the user's own addresses in the Messages database and lets messages from those addresses through automatically.

**How does a second person reach Claude through iMessage?**
Other senders are added by handle. Only the user's own detected addresses get through without being added.